**Five beliefs that break a workflow-aware client**

Claude Managed Agents (beta) lets an agent start a *dynamic workflow run*, which spreads many-piece work across threads inside one session. Client code written for a single agent loop often carries these assumptions.

*"With no thread working, the session goes idle."* A running run holds the session at `running` even when none of its threads is busy. The one `session.status_idle` possible in that state has `requires_action`, and it needs two conditions: no thread working, and one waiting on your client.

*"The run ended, so idle comes next."* The agent is sent an ending notice, and the session usually remains `running` through its turn on that notice. A `requires_action` or `retries_exhausted` idle can arrive first, and an interrupt or the budget can hold the notice back.

*"`requires_action` tells me when a tool needs me."* While sibling threads in the run keep working, that idle never comes. Respond to `agent.tool_use`, `agent.mcp_tool_use` or `agent.custom_tool_use` on arrival. Custom tools, confirmations and self-hosted sandbox calls from run threads all surface on the primary thread's stream, the session-level one.

*"Idle means the runs are finished."* Paused runs don't hold the session at `running`, so `idle` can appear with every open run paused, at the budget (`budget_reached`) or after an interrupt. Before an archive, a delete or an `agent` update, ask the agent to stop its runs or wait for each `workflow_run.status_ended`; a paused run might never end unaided. Archive and delete then go out once the session is `idle`.

*"Each run goes running, then idle, once."* The two statuses can alternate over several pauses. A run that an in-flight model request starts during a budget pause might open with `workflow_run.status_idle`, and a run ending while paused goes straight to `status_ended`, which closes the pause too.